# Why closing the direct route is a separate change for a Claude Enterprise MCP tunnel

An MCP tunnel stack in Claude Enterprise includes a tunnel client, which holds the outbound connection to Anthropic. That connection can pass through an organization's HTTP forward proxy. On Helm, the chart's egress policy governs where the stack's pods may connect, and two of its values matter here: `networkPolicy.egress.anthropic` and `networkPolicy.egress.mcpServers`.

Consider a stack that is already running, whose operator added the forward proxy under `mcpServers` in the egress policy. That entry is temporary, and the pods still have a direct route to Anthropic. A second change finishes the policy and takes that route away.

Timing decides whether the second change is safe. A tunnel client that lacks the forward proxy's address talks to Anthropic directly, and it drops its connection once the egress policy shuts that path. The change therefore waits until the client's `doctor` command, run on each gateway pod, shows that the pod goes through the forward proxy:

```bash
kubectl -n mcp-tunnel exec <pod> -c tunnel-client -- \
  /tunnel-client doctor --config /etc/tunnel-client/config/tunnel-client-config.yaml
```

A pass means that both `relay.anthropic.com` hostnames have a `path` line naming the forward proxy and an `auth` line starting with `OK`.

Once every pod passes, the work has three ordered steps. The operator first gives `networkPolicy.egress.anthropic` in `values.yaml` the IP ranges and port of the forward proxy, so the Anthropic rule points at it. Next, the forward proxy comes out of `networkPolicy.egress.mcpServers`. Last, the operator applies the change to the running tunnel stack.